**Several updates piled up for one async call. One `tool_result` block each?**

Send one block. With async tools on the Claude API, a `user` message carries a single result for each call. When a call has several late outputs waiting (outputs produced after you answered it with `"status": "running"`), join them and use the `status` of the newest one. For text, put a line break between the outputs.

Here a progress update and the completed outcome are combined:

```json
{
  "type": "tool_result",
  "tool_use_id": "toolu_01",
  "content": "Job 12: half of the tests have run.\n227 passed, 1 failed: test_login",
  "status": "completed"
}
```

The joining applies to late outputs only. Don't merge a late output into the call's first running result.